**Q: `claude_computer_use_allowed_apps_changed` shows `current_value: 0`. I assume an empty allowlist means no restrictions?**

The opposite holds: 0 means the list allows no app. An organization's allowed apps list for computer use names the only apps on members' computers that Claude can ask to use while that list is in use. Changes to it appear in the Compliance API activity feed (`GET /v1/compliance/activities`) as `claude_computer_use_allowed_apps_changed` (`ClaudeComputerUseAllowedAppsChanged`). The `current_value` is the number of app IDs on the list immediately after the change, and it is always set. The `previous_value` is the number before the change. A null there has two possible meanings: no list had been saved, or the stored list could not be read.